Which web fetch version to put in `type` depends partly on the options a Claude API request needs. Bypassing cached content calls for at least `web_fetch_20260309`, the version that introduces `use_cache`. Response inclusion control for agentic workflows calls for at least `web_fetch_20260318`, which introduces `response_inclusion` and accepts `use_cache` too. The older `web_fetch_20250910` and `web_fetch_20260209` versions predate both parameters.